**Q: I changed the name in our plugin's manifest from `sales-toolkit` to something catchier, and now uploading it as a new version fails. What does the upload expect?**

When you create a version through the Claude Enterprise Plugins API (`POST /v1/organizations/plugins/{plugin_id}/versions`), the `name` in the uploaded manifest must equal the existing plugin's `name`. A mismatch returns `400`, so set it back to `sales-toolkit` and upload again.

Otherwise the request has the same body as creating a plugin: `files[]` for the content and `release_notes` for the notes. The same upload requirements apply, and breaking them also yields `400`. Size has its own status code, as a request body over 200 MB returns `413`.